Gideon wrote the script that brings up new machines for his team's Claude Code sessions. It fails now and then, and he can't tell whether it is running out of time, being killed, or returning an error.

In a Claude Code self-hosted environment, in public beta on Team and Enterprise plans, that script is the `spawn-runner` hook, which is invoked by the orchestrator, the optional process that starts runners as sessions queue. On Claude Code v2.1.341 or later, the orchestrator breaks the hook's failures down in this Prometheus series:

```
claude_code_self_hosted_orchestrator_spawn_hook_failures_total{cause}
```

The `cause` label takes one of six values: `exit_code`, `timeout`, `signal`, `exec_error`, `session_refused`, or `setup_error`. To see how long the script takes, Gideon can chart `claude_code_self_hosted_orchestrator_spawn_hook_duration_seconds`, a histogram of hook durations, next to the `timeout` count.